**Q: Picking tools for a demo where I live-type commands to Claude on Bedrock. I like `ant`. Any gotcha?**

It depends on which Amazon Bedrock endpoint the demo targets. Claude in Amazon Bedrock serves the Messages API on `bedrock-mantle`, and the `ant` CLI doesn't sign requests for that endpoint. Call it with cURL, whose `--aws-sigv4` option does the signing, or with the Anthropic client SDK, for example `AnthropicBedrockMantle` in Python.

The other endpoint is `bedrock-runtime`, home of the `InvokeModel` and `Converse` APIs. You can call that one from the CLI. So `ant` is an option for a `bedrock-runtime` demo, while a `bedrock-mantle` demo should be typed in cURL or run from a short SDK script.